**Worked example: tracing a delete to its purpose in an EFS bucket**

An administrator holds an Amazon S3 bucket for Enterprise Frontier Safeguards (EFS) on Claude Platform, built from Anthropic's CloudFormation template. She has turned on CloudTrail data events for it. An event for a delete names the role and its source identity, the purpose label that Anthropic must supply as `sts:SourceIdentity` when assuming a role. Lifecycle expiry does not appear in these events.

Role names follow `anthropic-efs-${RoleDigest}-<purpose>`, with `RoleDigest` being her stack's 20-character value. For five of the seven roles she writes down the accepted identities:

| Role suffix | Accepted source identity |
|---|---|
| `-ingest` | `anthropic-efs-ingest` |
| `-read` | `anthropic-efs-read` |
| `-maintenance` | `anthropic-efs-maint-manifest`, `anthropic-efs-maint-rewrite`, `anthropic-efs-maint-reclaim`, `anthropic-efs-maint-backstop` |
| `-media-erasure` | `anthropic-efs-purge` |
| `-verify` | `anthropic-efs-verify` |

**Event A** shows `anthropic-efs-purge` removing a version under `media/`. The identity belongs to the media-erasure role, even though the words differ. That role exists for Anthropic's media purge: it lists versions with `s3:ListBucketVersions` and permanently deletes them with `s3:DeleteObjectVersion`, in `media/` and `safeguards-data/media/` only.

**Event B** shows `anthropic-efs-verify` deleting an object under `safeguards-data/verify/`. This is the small test object that "Test setup" and later checks write, read and delete.

She expects no delete carrying `anthropic-efs-read`. The read role can only get and list within `slab/`, `media/`, `slab-manifest/` and the matching folders under `safeguards-data/`, and its one KMS permission is `kms:Decrypt` on the bucket's key.